**Coming from hand-written JSON Schema. If I switch to typed classes in the Claude PHP SDK, which schema types do my properties get?**

For structured outputs, the SDK maps native PHP 8 property types directly: `string` becomes `"string"`, `int` becomes `"integer"`, `float` becomes `"number"`, `bool` becomes `"boolean"` and `array` becomes `"array"`. A property typed as a class that implements `StructuredOutputModel` becomes a nested object.

```php
use Anthropic\Lib\Concerns\StructuredOutputModelTrait;
use Anthropic\Lib\Contracts\StructuredOutputModel;

class Brand implements StructuredOutputModel { use StructuredOutputModelTrait; public string $name; }

class Product implements StructuredOutputModel
{
    use StructuredOutputModelTrait;

    public string $title;
    public int $stock;
    public float $price;
    public bool $onSale;
    public Brand $brand;
}
```

In `Product`, `$stock` is an `"integer"`, `$price` is a `"number"` and `$brand` is a nested object. Arrays get an `items` schema only when their declared element type is a nested `StructuredOutputModel`.